The `anthropic_service_account` data source in the Anthropic Terraform provider exposes `id`, `name` and `description` as read-only strings. They describe a service account, a named non-human identity within the caller's organization. The schema gives them as follows:

```
- `description` (String) Optional free-text description.
- `id` (String) ID of the service account.
- `name` (String) Admin-chosen slug identifier.
```

The `name` is a slug picked by an admin, while the `description` is free text and is optional.